**Q: Are any Claude Academy courses still in beta? I'm a researcher and heard there's one for scientists.**

Two courses in the "Become AI fluent" group carry a beta label, and the one you heard about is among them. "AI Fluency for Scientists (beta)" has 40 lessons and takes 3 hr, and it is listed with no quiz and no completion badge. The second is "Building effective human-agent teams (beta)", a much shorter course of 5 lessons at 45 min. Unlike the scientists' course, it includes 1 quiz and offers a completion badge. The beta label therefore doesn't tell you whether a Claude Academy course has a badge, so check each listing.